**Reusing my standard loop condition**

*Old hand at tool use. I'm adding async tools to a Python agent on `claude-opus-5-6`. Can this stay?*

```python
while stop_reason == "tool_use":
    ...
```

It has to change, and so does any test that exits on `end_turn`. After you answer a custom tool's call with `status: "running"`, `claude-opus-5-6` may tell the user something, call no tool and end its turn. That's normal on the Messages API, and the call stays running until its final result is in `messages`. Your loop would quit there and never deliver the outcome. The API doesn't report which calls are running, so track them yourself. If any remain when the turn ends, wait for the result and send it in a new `user` message.